**My colleague looks at a Clarity click heatmap, sees one button with a lot of clicks, and calls it a lot of conversions. Is there something in Automations.app's Microsoft Clarity Skills plugin for Claude that reads heatmaps more carefully?**

The clarity-click-heatmaps skill is meant for that. As described in the plugin's Claude marketplace listing, it interprets aggregate Microsoft Clarity click heatmaps and element-level click distributions, meaning how clicks are spread across the individual elements of a page. It does this without confusing clicks with users or conversions. Applied to your colleague's button, the skill would treat the number as a count of clicks, separate from a count of users and separate from a count of conversions.